**Is there one "done" signal for an eval-driven cost search on a Claude app, or do I just run until the budget is gone?**

Neither. When you cut cost at equal-or-better quality against an eval, each lever has its own stopping point:

- **Prompt rounds:** stop after two consecutive variants fail to beat the incumbent (your current best) beyond the noise band, the eval's run-to-run variation. Cap at roughly 3-4 rounds per model.
- **Effort reductions:** stop inside the noise band.
- **Model×effort walk:** it ends when no untested model/effort pairing projects cheaper than the incumbent and the extension trigger is quiet.
- **Overall search:** ship if the joint confirm run passes its gates. If it fails, report the best gated configuration.